Patience is a remedy in just one case where refreshing a linked cloud account in the Verification Portal leaves a Claude Platform organization unlinked, and then only if the organization was created recently. An organization reported as managed under another Verification Portal profile calls for signing in as its admin or contacting Anthropic support, not for waiting. The case that does call for a few minutes' wait and another click on **Refresh** is “No Claude Platform organization was found for this account”.